A team that reaches Claude through Amazon Bedrock, through Claude Platform on AWS, through Claude Models on Google Cloud (Anthropic managed), or directly through the Claude API can run autonomous agent sessions on that platform. The feature that provides them is Claude Managed Agents. Those four are its supported platforms, and on each one the feature carries beta status.